# How to install an exported configuration as the Linux managed file for Claude Desktop on 3P

On Linux, Claude Desktop on third-party (3P) has exactly one managed source: `/etc/claude-desktop/managed-settings.json`. No per-user managed location exists. A setting meant for one person is made in the in-app configuration window, which saves to `~/.config/Claude-3p/configLibrary/`.

1. **Update Claude Desktop on the device.** Earlier versions reject the exported file.
2. **Build the configuration.** Open the in-app configuration window at **Developer → Configure Third-Party Inference…** and enter the settings.
3. **Export it.** Click **Export** and choose **JSON config**.
4. **Leave the contents alone.** The exported file is saved unedited. One exception applies: when setting up `sshHostProgramsPreinstalled`, its keys go at their nested places in the export.
5. **Place it with safe ownership.** In this example the export was saved as `export.json`:

```bash
sudo install -d -o root -m 755 /etc/claude-desktop
sudo install -o root -m 644 export.json /etc/claude-desktop/managed-settings.json
```

6. **Fully quit and reopen the app.** Configuration on a device takes effect at launch, so do this after every change.

Step 5 matters because the app honors the file only when the user it configures cannot edit it. The requirements are:

* `managed-settings.json` is a regular file and not a symlink. Root owns it, the users it configures can read it, and it is neither group-writable nor world-writable.
* `/etc/claude-desktop` is a real directory and not a symlink. Root owns it too, and it is neither group-writable nor world-writable.